BillingMart's MCP server, which connects Claude to a user's BillingMart workspace, uses BillingMart's first-party API, meaning the API that BillingMart itself provides. Its Claude marketplace listing also states that the server supports sandbox workspaces, which are meant for testing without affecting live customers.